**Q: How should I define the wrapper tool that lets Claude bundle several tool calls? What name and fields does it take?**

The Claude Cookbook recipe published March 5, 2025 defines this meta-tool for the Claude API with the name `batch_tool` and the description "Invoke multiple other tool calls simultaneously". Its `input_schema` is an object with one required property, an array called `invocations`. Each item in the array is an object with two required strings: `name`, the tool to invoke, and `arguments`, the arguments to that tool.

An input that fits this definition looks like this in Python:

```python
{
    "invocations": [
        {"name": "get_weather", "arguments": '{"location": "San Francisco, CA"}'},
        {"name": "get_time", "arguments": '{"location": "San Francisco, CA"}'},
    ]
}
```

Because `arguments` is a string, your code parses it with `json.loads` before running the named tool.